**A risky shortcut: reusing the platform's bucket project**

It can look convenient to route a new customer's traffic through the Google Cloud project where a platform already saved its Enterprise Frontier Safeguards (EFS, beta) bucket. For an end customer holding their own bucket on Claude Models on Google Cloud (Google managed), that is not allowed. Sending from any project with an EFS bucket set, or one that another organization uses for EFS, might break the requests or keep the data from ever arriving in the customer's bucket. Suitable sending projects for these Messages API requests are set up through the platform's Anthropic account team.